# Tracing Three PHP Properties From Class to Response

With structured outputs, a stable feature of the Claude API, a JSON schema defines the shape of the response. The Claude PHP SDK produces that schema from a model class, and the rules attached with its `#[Constrained]` attribute (`Anthropic\Lib\Attributes\Constrained`) do not all take the same route. A wholesale order shows both routes.

```php
use Anthropic\Lib\Attributes\Constrained;
use Anthropic\Lib\Concerns\StructuredOutputModelTrait;
use Anthropic\Lib\Contracts\StructuredOutputModel;

class WholesaleOrder implements StructuredOutputModel
{
    use StructuredOutputModelTrait;

    #[Constrained(format: 'email')]
    public string $buyerEmail;

    #[Constrained(description: 'Units ordered', minimum: 12, multipleOf: 12)]
    public int $units;

    #[Constrained(minLength: 3, maxLength: 20)]
    public string $reference;
}
```

Every rule is a named argument, and one attribute can carry several.

**Before the request.** The SDK builds the schema to send.

| Property | Sent in the schema | Removed and appended to the description |
| --- | --- | --- |
| `$buyerEmail` | `format` | nothing |
| `$units` | `description` | `minimum`, `multipleOf` |
| `$reference` | no constraint | `minLength`, `maxLength` |

**At the API.** The email format on `$buyerEmail` is part of the schema, so the API enforces it. For `$units`, the API sees an integer whose description mentions the lower bound and the multiple. Those two limits are text at this stage, and the API does not enforce them. The same holds for the length limits on `$reference`.

**After the response.** The SDK validates the returned data against the constraints that it removed. This is where `$units` is checked for being at least 12 and divisible by 12, and where `$reference` is checked for a length between 3 and 20.

One more argument, `maximum`, follows the second route. Together with `minimum`, `multipleOf`, `minLength` and `maxLength`, it completes the SDK-validated group.